A slower brief is the accepted fallback and a half-built one never is, according to Anthropic's Claude for Financial Advisors plugin. So when a subagent read errors on dispatch, hits the concurrent-subagent limit, answers `CANNOT CALL` or is still missing as the turn closes, Claude is instructed to run it itself instead of dispatching it again, keeping the system, tools, schema and window unchanged. Two cases are exempt because they await the advisor: an `IDENTITY MISMATCH` return and an undispatched read held for the book-of-record question. The estate-and-tax-brief skill states this as "Finish every read in this turn."